A school principal, Devon, wants Claude to write his Friday staff memo the same way every week, but he assumes that setting this up takes programming. It does not. The feature he needs is a Claude skill, a saved approach that Claude applies to matching tasks, and creating one is an act of description.

Devon supplies three things. He names the format, for example three sections with at most three bullets each. He sets the tone, such as direct and factual, written for teachers to skim. He pastes one real memo he was happy with. He sends all of this in one message asking Claude to create the skill, and the finished skill hands format, tone and example to Claude in one move.

On Free, Pro, Max and Ultra plans, Code execution and file creation must be enabled in Settings > Capabilities.